The ignore-emotions instruction is a sample line for a Claude ticket-classification prompt. It reads: "Ignore all customer emotions. Focus only on analyzing the intent of the customer's request and what information the customer might be asking for." It targets tickets from dissatisfied customers, where a model such as `claude-haiku-5-5` might prioritize the emotion over the problem underneath. The wording is one example of directing Claude on whether customer sentiment should be prioritized.